`ANTHROPIC_WORK_ID` holds the ID of a work item in self-hosted Claude Managed Agents (beta), and it is not set automatically in operations tooling that runs outside the worker host. Set it to the target item's ID yourself before stopping a session. The List Work Items endpoint gives you the ID. It rejects the organization API key, so authenticate with the environment key:

```
Authorization: Bearer $ANTHROPIC_ENVIRONMENT_KEY
```